**We register a lot of prompt hooks and agent hooks on the same event. I heard Claude Code caps how many run at once but doesn't drop the extras. Have I got that right?**

You have. Claude Code 2.1.302 changed prompt hooks and agent hooks so that at most 12 of one event run at a time. The limit concerns how many run concurrently, and the hooks beyond those 12 wait their turn. If an event has more than 12 prompt and agent hooks to run, expect some of them to start later than the others instead of all starting together.